While sketching an architecture diagram for a wedding seating planner, a developer reaches the arrow that carries the `assign_table` definition to the Claude API. She wants the arguments to match her schema, and she wonders whether the definition lingers after a request finishes.

Strict tool use, turned on with `strict: true` in the tool definition, makes Claude's tool inputs follow her JSON Schema. It also involves one temporary cache. The API compiles the tool's `input_schema` into a grammar and caches the tool schema for up to 24 hours. That window is measured from the schema's last use, not from the first time it was sent.

Her diagram therefore needs a note reading "tool schema cached up to 24 hours since last use." The cache holds compiled schemas separately from message content, meaning the prompts and responses.